An operations analyst at a wholesaler complains that the order-entry agent is slow, and a colleague proposes grouping its clicks together. She asks what they would gain and what could go wrong.

The proposal is batch tools, such as `computer_batch` and `browser_batch` in Anthropic's computer use reference implementation, which run a list of sub-actions in one tool call. According to Anthropic's May 13, 2026 guidance, a workflow with N mechanical actions becomes a single round trip instead of N round trips. On long-horizon tasks this meaningfully reduces wall-clock time and output token spend.

The risk is compounding error. Suppose action 2 depends on visual state that action 1 changed, and action 1 misses. The rest of the batch then operates on stale assumptions, and the agent can drift without ever seeing a screenshot of the actual state. Anthropic treats batch tools as experimental and recommends them for self-contained sub-actions.